A university lab's systems technician has found that Claude's on/off setting, and the environment it runs in, are set on a Slack channel itself. He wants the identifier attached to that origin, and he is unsure whether it will look like Slack's code or something else.

In the `anthropic_beta_claude_tag_slack_channels` data source of the Anthropic Terraform provider (public beta), each item's `sources` block names the settings level behind each Claude Tag setting. Under both `items.sources.enabled` and `items.sources.environment_id`, the `slack_channel` level carries one read-only string, `slack_channel_id`. Its value is the channel's identifier, starting with `slch_`.

The name overlaps with the data source's optional `slack_channel_id` argument, which takes Slack's identifier, such as `C0456EFGH`. He should not pass the `slch_` value there. The paths to read are:

```
items.sources.enabled.slack_channel.slack_channel_id
items.sources.environment_id.slack_channel.slack_channel_id
```